**AWS SigV4 signing for List Review Cases**

AWS SigV4, a way of signing requests with AWS credentials, authenticates a curl call to the beta List Review Cases endpoint on Claude Platform on AWS. It takes the place of the bearer API key that the direct Claude API call uses. Three curl options do the work: `--aws-sigv4` names the region and the `aws-external-anthropic` service, `--user` supplies the access key ID and secret, and a header carries the session token.

```bash
--aws-sigv4 "aws:amz:$AWS_REGION:aws-external-anthropic" \
--user "$AWS_ACCESS_KEY_ID:$AWS_SECRET_ACCESS_KEY" \
-H "x-amz-security-token: $AWS_SESSION_TOKEN"
```